A request for "viral", "punchy", "hook style" or "attention grab" captions leads Claude to `--style reels-pop` when captioning with QuickDesign. Asking for a "lyric video", "music video" or "karaoke" points to `--style karaoke`; "editorial", "minimal", "professional" or "clean" points to `--style minimal`; and "single word pop", "creator selfie" or "TikTok-style" points to `--style tiktok`. With no style mentioned, the flag is left off. This mapping for `quickdesign video subtitle` comes from the quickdesign skill in the anthropics/claude-plugins-community repository.